**Ruby, PHP and the CLI always lag on new betas, right? Do I set the memory header by hand there?**

*Talking about Claude Managed Agents memory stores.*

Not this time. As of July 2, 2026, all of these releases sent the `agent-memory-2026-07-22` beta header on every memory store call, in place of `managed-agents-2026-04-01`:

| SDK | Version |
|---|---|
| Ruby | 1.55.0 |
| PHP | 0.36.0 |
| CLI | 1.16.0 |
| TypeScript | 0.110.0 |
| Python | 0.116.0 |
| Go | 1.56.0 |
| Java | 2.48.0 |
| C# | 12.35.0 |

Manual work is needed where your code passes `betas` explicitly on memory store calls. There, swap `managed-agents-2026-04-01` for `agent-memory-2026-07-22` and don't append a second value, because sending both headers returns a `400` error.